**Why a `--force` or `--amend` command is not auto-approved in Claude Code**

A `git` or `gh` command using a flag such as `--no-verify`, `--amend` or `--force` counts as dangerous in one of Claude Code's slash commands and does not get automatic approval there. Version 2.1.229 (August 12, 2026) removed auto-approval for such commands. The slash command that changed was `/commit-push-pr`.